Lawyers taking over an internal investigation for litigation or a deeper review get a document covering the full context, with legal exposure analysis included. The same document sets out evidentiary threads still open, credibility questions still in dispute, and the documents that would matter most in litigation, beneath a work-product header that differs by role. In Anthropic's claude-for-legal repository, the employment-legal plugin's internal-investigation skill names this the outside counsel briefing.